# Which Archive Workspace request fits your platform?

The beta Archive Workspace method of the Claude API's organization API has three curl forms. Each is a POST, each sends `anthropic-version: 2026-10-21`, and each places the string path parameter `workspace_id`, which names the workspace to archive, just before `/archive`. The host and the authentication are what differ.

**Choose the direct Claude API form if you authenticate with an Anthropic API key.** The key travels as a bearer token, and the body is empty.

```bash
curl https://api.anthropic.com/v1/organizations/workspaces/$WORKSPACE_ID/archive \
    -X POST \
    -H 'Content-Length: 0' \
    -H 'anthropic-version: 2026-10-21' \
    -H "Authorization: Bearer $ANTHROPIC_API_KEY"
```

**Choose the Claude Platform on AWS form if you work with AWS credentials.** The host includes the AWS region, curl signs the request with SigV4, and two more headers carry the session token and an `anthropic-workspace-id` value.

```bash
curl https://aws-external-anthropic.$AWS_REGION.api.aws/v1/organizations/workspaces/$WORKSPACE_ID/archive \
    -X POST \
    -H 'anthropic-version: 2026-10-21' \
    --aws-sigv4 "aws:amz:$AWS_REGION:aws-external-anthropic" \
    --user "$AWS_ACCESS_KEY_ID:$AWS_SECRET_ACCESS_KEY" \
    -H "x-amz-security-token: $AWS_SESSION_TOKEN" \
    -H "anthropic-workspace-id: $ANTHROPIC_AWS_WORKSPACE_ID"
```

**Choose the Google Cloud (Anthropic managed) form if your access runs through a Google Cloud project.** The host is `claude.googleapis.com`, the project appears in the URL ahead of the usual path, and the bearer token comes from gcloud.

```bash
curl https://claude.googleapis.com/v1/projects/$ANTHROPIC_GOOGLE_CLOUD_PROJECT/locations/global/claudeOrganization/invoke/v1/organizations/workspaces/$WORKSPACE_ID/archive \
    -X POST \
    -H 'Content-Length: 0' \
    -H 'anthropic-version: 2026-10-21' \
    -H "Authorization: Bearer $(gcloud auth application-default print-access-token)"
```

The AWS command uses two separate variables that are easy to confuse. `$WORKSPACE_ID` fills the path parameter and selects the workspace to archive, whereas `$ANTHROPIC_AWS_WORKSPACE_ID` fills the header.